Managed Agents on Claude Platform handles `search_result` blocks, which carry a developer's content with a source and title, more narrowly than the Messages API. The blocks are accepted only in tool results. Each one should set `citations.enabled` to `true`. The `agent.message` events that Managed Agents emits don't include citations.

```json
{
  "type": "search_result",
  "source": "kb://article-1234",
  "title": "Article Title",
  "content": [{"type": "text", "text": "Article text"}],
  "citations": {"enabled": true}
}
```